Checking working-time rules on a schedule, reading live leave balances and reviewing absence policies, looking up staff groups, roles and department structures, and viewing, creating, assigning or publishing shifts by department, employee or date are four kinds of task that Claude can handle for a connected account. They correspond to the Compliance, Absence, Employees and Scheduling capability areas of Planday, the early-access integration in the Claude marketplace.